One offer is all a business owner gets from Claude about putting a report on a recurring schedule. The timing is fixed as well: the offer comes after a useful run, and once made it is not repeated. The schedule in question is called the cadence, and the once-only rule for offering it comes from report-pack, a skill in Anthropic's Small Business plugin that delivers custom recurring reports.